**Q: My Bedrock Managed Agents stream just produced an event called `agent.mcp_elicitation`. What is it asking for, and who is supposed to deal with it?**

An MCP server (a tool provider using the Model Context Protocol) cannot finish a tool call until a person does something, such as signing in or giving consent at a link. MCP's name for this kind of request is an elicitation, and the Claude Managed Agents beta on Amazon Bedrock surfaces it as `agent.mcp_elicitation`.

The person in question is specific. It is the one who signed in through an identity provider and created the session, recorded as the `person_actor` in the session's `created_by`. Show the request to that person, then send a `user.mcp_elicitation_response` event with the answer.